**A simple rule for choosing hostnames?**

*I keep second-guessing each line of our authorization server's metadata. We're doing the split approach on a Claude Enterprise MCP tunnel. How do I decide?*

Ask who calls the URL. Whatever Claude calls goes on the tunnel hostname of the authorization server's route. That covers `issuer`, the token and registration endpoints, and any revocation or userinfo endpoint. Members' browsers call `authorization_endpoint`, so it needs a hostname that browsers can reach, and a browser can't load a tunnel hostname. For a route named `auth`, the excerpt looks like this:

```json
{
  "issuer": "https://auth.abc123.tunnel.anthropic.com",
  "authorization_endpoint": "https://sso.example.corp/authorize",
  "token_endpoint": "https://auth.abc123.tunnel.anthropic.com/oauth/token",
  "registration_endpoint": "https://auth.abc123.tunnel.anthropic.com/oauth/register",
  "code_challenge_methods_supported": ["S256"]
}
```

URLs that the MCP server calls, `jwks_uri` and any introspection endpoint, stay on a hostname that it can reach.